**stub (Claude marketplace plugin)**

stub is an accounting plugin listed in the Claude marketplace on claude.com, at `https://claude.com/marketplace/plugins/stub`. Its listing sums it up in one line: "Super simple AI native accounting". The page carries an "Add to Claude" button and a list of the tools the plugin offers, with names such as `create_account`, `add_journal_line` and `delete_expense`. The one-line description is the listing's own wording for the product.